The beta header mechanism on the Claude API gives access to experimental features and new model capabilities that aren't yet part of the standard API. Linked billing is one feature that uses it. This Claude Platform OAuth feature, in beta, lets a customer's own Claude organization pay for the usage in your product, and its required header value is `user-profiles-billing-2026-10-01`. You need that value only on requests that send the `billing_policy` field.